**Why private Slack threads with Claude can't be moved to a new thread**

Taking a conversation out of a private channel, a direct message, or a group direct message would put it in front of a different audience. For that reason, Claude in Slack does not fork threads from any of those three places. A thread qualifies only when it is in a public channel and Claude is taking part in it. This restriction applies to `!fork`, the Claude Tag command for continuing a thread's conversation in a new thread.